# Questions users ask about web tool settings in Claude Desktop on 3P

**What can I control?**
In Claude Desktop on third-party (3P), you can make the built-in Web Search and Web Fetch tools stricter for yourself than your administrator's configuration requires. You can't make either one looser.

**Where is the setting?**
Go to **Plugins > Your plugins > Show all** and find **Web search** and **Web fetch** under **Built-in tools**. You can also open the **+** menu in the message box and select **Plugins**, then **Connectors**.

**What do the values mean?**
Each setting covers your sessions in both the Claude and Code tabs.

- **Default** leaves it to the configuration and the session's permission mode whether Claude asks first.
- **Always ask** makes Claude ask before every call to the tool, even in Auto mode.
- **Blocked** means that Claude can't use the tool.

**When does a change start to apply?**
In a chat or task that is open in the Claude tab, it applies from your next message. In an open Code session, tightening applies right away. Loosening waits while work is still running in the session, such as a background command. Before Claude Desktop 20.10192.0, loosening waits until the Code session next starts.

**Which row controls search?**
That depends on who runs the search. The **Web search** row appears when your inference provider or gateway runs Web Search and the administrator's `disabledBuiltinTools` list doesn't include it. Your administrator may instead have configured the built-in web search, a server that lets them choose the search backend. That server has its own row under **Plugins > Your plugins > Show all** and under **Plugins** in the **+** menu, and you control search from there.